Who answers for a particular skill or tool when several teams share one agent? For a skill and the eval that tests it, the answer is the domain team, with a single named individual held responsible. For a tool, ownership follows the underlying API, so the team that owns that API also owns the tool. These two assignments come from the "Who owns what" table in `skill/templates/CONTRIBUTING-skills.md`, part of the anthropics/single-agent-loop-kit repository.